**Our parent organization is disabling the Compliance API. Will my linked org's feed stop?**

*I run a Claude Console organization under a Claude Enterprise parent, and we have Enterprise Frontier Safeguards. Should I expect our Activity Feed integration to die?*

No. Turning off Anthropic's Compliance API for a parent organization leaves it on for linked Claude Console organizations with Enterprise Frontier Safeguards, so yours stays enabled.

Expect limits while the parent's is off. Only these endpoints work, and only with a credential restricted to your organization:

- `GET /v1/compliance/activities`
- endpoints under `/v1/compliance/transparency_log/`
- endpoints under `/v1/compliance/review/cases` and `/v1/compliance/review/notices`
- `GET /v1/compliance/review/items/{item_id}`

Every other Compliance API endpoint returns an error. Activities belonging to the parent, such as your members' sign-ins and group changes, aren't recorded.